Rather than sequencing whole genomes, a rare-disease lab captured only targeted coding regions, and its bioinformatician wonders how to tell the pipeline to restrict itself to those regions.

nf-core/sarek has a whole-exome (WES) mode, switched on with `--wes`. The Bio-Research plugin's reference lists its default as false, so it has to be set explicitly. It also has a condition: `--wes` requires `--intervals`, which points to a BED file of the targeted regions. For version 3.7.1 the full command is:

```bash
nextflow run nf-core/sarek -r 3.7.1 -profile docker \
    --input samplesheet.csv --outdir results --genome GRCh38 \
    --wes --intervals /path/to/targets.bed \
    --tools haplotypecaller,snpeff
```

The bioinformatician replaces `/path/to/targets.bed` with the lab's own BED file. The tools shown are GATK HaplotypeCaller for calling and `snpeff` for functional annotation.